Working across branches and time points is something engineers can do once they know a codebase well enough. Given sufficient context and direction, Claude can also do it, according to Anthropic's article "Onboarding Claude Code like a new developer: Lessons from 17 years of development." That article covers Brendan MacLean's work on Skyline, whose AI context sits in a separate repository, pwiz-ai, so that it applies across all branches and time points.